**Worked Example: A Mixed Set of Records in Health Data Avatar (HDA)**

Consider a person whose medical records consist of a handwritten letter, a few lab results, a prescription, and a scan, written in more than one language. The steps below follow those records through the capabilities that the Claude marketplace listing claims for the Health Data Avatar (HDA) plugin.

1. **Collecting.** All four kinds of record are among those the listing names. It says HDA helps users securely collect, structure, and search medical data from these, and also from PDFs, clinical notes, and health journals. Data from wearables and apps is listed as coming soon.

2. **Parsing and summarising.** The mix of languages is covered by the listing's claim that HDA parses files in multiple languages. Summaries come in the person's preferred language.

3. **Organising.** HDA builds timelines, and the listing says it converts fragmented records into AI-readable context.

4. **Checking.** The person can open the transcription (the text version) of the handwritten letter and compare it with the original. Reviewing and editing transcriptions is possible at any time, the listing says.

5. **Adding more.** The health history is not closed at this point, because the listing says users can continuously enrich it.

On Claude's side, the plugin supplies exactly two listed tools, named `get_files_manifest` and `get_file_transcript`.